A brand manager's engineer is sketching a homemade mini-language for content checks and keeps adding special cases for "either of these" and "both, but not that."

The Claude Cookbook guide "Content policy enforcement with Claude" defines a small JSON rule language that covers this. The smallest piece is a leaf assertion, one test on one field, shaped `{"field": ..., "op": ..., "value": ...}`. Leaves combine with `all`, `any` and `not`. The operators are `eq`, `neq`, `gt`, `gte`, `lt`, `lte`, `in`, `not_in`, `contains`, `not_contains`, `regex` and `exists`.

Using fields from the guide's fictional ad-creative schema, this condition holds for an alcohol ad with no disclaimer or with targeting below 21:

```json
{"all": [
  {"field": "ad_category", "op": "eq", "value": "alcohol"},
  {"any": [
    {"not": {"field": "disclaimer_present", "op": "eq", "value": true}},
    {"field": "target_min_age", "op": "lt", "value": 21}
  ]}
]}
```

The guide's policies are made up and are not compliance guidance.